**A terminal tool that prints only part of the story**

A developer ships a command-line agent, built on Claude Opus 5.6 through the Claude API, that upgrades dependencies in open-source repositories. Her renderer prints only `text` blocks. Users see the opening plan and brief remarks, but the fuller updates during the work are missing.

Claude Opus 5.6 uses two channels. The plan and most short updates come as `text` blocks, while updates longer than a sentence or two come as progress-update `thinking` blocks, empty by default. Showing both takes two steps:

1. Send the following with the `thinking-display-updates-2026-08-18` beta, so each progress-update block carries a summary of its update while reasoning stays hidden:

```json
{"thinking": {"type": "adaptive", "display": "updates"}}
```

2. Change the renderer to print the `text` blocks and every `thinking` block that has text.